A team building an inventory system for bike shops uses an agent to refactor code. All the material it needs is in the repository, and the system prompt currently contains the line "please don't browse the internet." Managed Agents can switch those tools off in configuration, which is the recommended setting unless a job needs the web.

The agent toolset is the `agent_toolset_20260401` entry in `tools`. Its `default_config` sets the defaults for the toolset, and `configs` holds per-tool settings. In Python:

```python
agent = client.beta.agents.create(
    name="Refactor Agent",
    model="claude-opus-5-6",
    tools=[{
        "type": "agent_toolset_20260401",
        "default_config": {"enabled": True, "permission_policy": {"type": "auto"}},
        "configs": [
            {"name": "web_fetch", "enabled": False},
            {"name": "web_search", "enabled": False},
        ],
    }],
)
```

With this entry the toolset is enabled by default under the `auto` permission policy, while `web_fetch` and `web_search` are each disabled by name.